**`org:admin`-only tokens: login versus federation**

`org:admin` as the sole OAuth scope has a different effect on logins and federation tokens in the Anthropic Terraform provider. The login isn't tied to any workspace. The federation token is tied to one, though the provider block's `workspace_id` can't pin it. That workspace is the federation rule's, or the one in the profile file's `workspace_id` setting if the rule covers several or all workspaces. To manage organization webhooks with such a federation token, the workspace must be the organization's default workspace.